The 1-hour cache duration is an extended option in Claude's prompt caching for cases where the default 5 minutes is too short. It comes at additional cost and is available on every platform that supports prompt caching. To turn it on, add `ttl` to the `cache_control` definition:

```json
"cache_control": {
  "type": "ephemeral",
  "ttl": "1h"
}
```